**`tool_actions` in the Claude Code Usage Report**

`tool_actions` is a map in each record of the Claude Code Usage Report, returned by the Claude API's beta endpoint `GET /v1/organizations/usage_report/claude_code`. Its keys are tool types. Each value has two numbers: `accepted`, the tool action proposals that the user accepted, and `rejected`, the proposals that the user rejected.

```json
"tool_actions": {
  "edit_tool": {"accepted": 25, "rejected": 3},
  "write_tool": {"accepted": 8, "rejected": 0}
}
```